`getValidToken(accountId)` is a token refresh function shown in the Zoom plugin's Marketplace Publishing & ISV Guide for multi-tenant Zoom apps. It loads the customer's row from the `zoom_installations` table and throws "Account not installed" when none exists. An unexpired access token is returned as stored. An expired one is refreshed, and the new access token, refresh token and expiry are saved first.

```javascript
if (new Date(installation.token_expires_at) < new Date()) {
  const newTokens = await refreshTokens(installation.refresh_token);
  
  await db.query(`
    UPDATE zoom_installations 
    SET access_token = $1, refresh_token = $2, token_expires_at = $3
    WHERE account_id = $4
  `, [
    newTokens.access_token,
    newTokens.refresh_token,
    new Date(Date.now() + newTokens.expires_in * 1000),
    accountId
  ]);
  
  return newTokens.access_token;
}

return installation.access_token;
```